A feature-flag ramp-down, in Anthropic's On-Call Kit, is proposed as a plan and then carried out by a human. The kit reads the feature-flag tool so that flag changes can be treated as timeline events during triage, but it does not write to that tool. The connection is read-only, the same as the kit's other bindings between capabilities and tools. In the `STACK.md` template of anthropics/oncall-kit, this connection is the `flags` capability.